**Q: Bit nervous here, I'm new to this. With sandbox auto-allow on in Claude Code, does Claude get to run `rm` on anything without asking me?**

Not on everything. Auto-allow is the option in Claude Code's Bash sandboxing that approves most sandboxed Bash commands with no prompt, and some deletions are among the exceptions. Claude Code can still ask about or block a top-level `rm` or `rmdir` command when its target is a recognized critical path. Note the two conditions: the command is top-level, and the path is one Claude Code recognizes as critical. This exception doesn't describe every deletion. Separately, the sandbox limits where commands can write, which by default means your working directories, a temporary folder at `$TMPDIR`, and some other folders.